The `condition` matcher of an Anthropic federation rule is a Common Expression Language (CEL) expression that can reference identity token claims in Workload Identity Federation (WIF) to the Claude API. With GKE Workload Identity, a token requested with `format=full` also includes `google.compute_engine.project_id`, `google.compute_engine.zone`, and `google.compute_engine.instance_name`. Referencing these claims in `condition` scopes access to a specific cluster or node pool, with an expression such as:

```text
claims.google.compute_engine.project_id == "my-project"
```